**A null effective limit does not mean a member is uncapped**

Having no limit for one period, such as `"daily"`, does not rule out a cap for another, such as `"monthly"`, because the Claude API resolves every period on its own. A `SpendSummary` row, which reports one member's effective limit, signals "no limit for this `period`" with `null`. Otherwise it gives a non-negative integer decimal string counted in the minor unit of `currency`, which is cents for USD. The field that carries this value is `amount`.